**Q: I'm new to this. Am I right that someone at my company has to switch something on before Chamelio works in Claude?**

Yes. Using the Chamelio connector in Claude requires Chamelio's MCP feature, and the organization's Chamelio admin is the person who turns it on. MCP stands for Model Context Protocol. Chamelio describes itself as an AI-native intelligence platform for in-house legal teams, and its Claude marketplace listing has an "Add to Claude" link, but the MCP feature is a stated requirement as well. A user who wants Claude to search contracts or track legal requests in Chamelio should check with the Chamelio admin that the feature is on. The connector's tools then run as the signed-in Chamelio user.